# The Claude Code HIPAA settings example

The anthropics/claude-code GitHub repository includes a HIPAA settings example, documented in `examples/settings/README-hipaa.md`. It offers sample `managed-settings.json` and `managed-mcp.json` files for an organization that has the HIPAA configuration applied and wants to limit how session content can leave a developer's computer. The files apply whether or not the HIPAA configuration is in effect.

## Two files

`settings-hipaa.json` is deployed under the name `managed-settings.json`. With it in place, sandboxed commands reach only the hosts that the organization lists. The retention period for local session data is 30 days as shipped, and the organization changes it by setting `cleanupPeriodDays` to its own retention period.

`managed-mcp-hipaa.json` is deployed as `managed-mcp.json`, beside the settings file, and its job is to turn MCP off. The `mcpServers` key in that file must be kept.

## Reach and versions

The settings file covers more than Claude Code in the terminal. It also governs local sessions in the Code tab of Claude Desktop and, by default, Cowork. The example needs Claude Code v2.1.285 or later, and the Code tab and Cowork need Claude Desktop v2.19675.0 or later.

## Status of the files

The README calls the files "a sample that we recommend as a starting point." Its warning places two responsibilities on the deploying organization: deciding what its own environment needs, and confirming that its configuration meets those needs.